An IT helpdesk product handles tickets that touch networking, licensing and hardware. The developer has packed instructions and tools for all three into one enormous prompt. He would prefer separate experts, with a lead agent that can go back to an expert and ask, "The cable is fine, what next?"

Subagent delegation in Claude Managed Agents (beta) is the approach for this. The session's agent delegates tasks to subagents and reads their reports. It is the right choice in two cases, and both apply here: the agent should follow up with a subagent after it reports, or it needs specialists that the developer lists, each with its own system prompt and tools. Follow-up works because a subagent's session thread stays available until it is archived. A dynamic workflow, which runs agents in the background through a program, would not fit, since the agent cannot message a run's threads.